**How to review Microsoft 365 write tools in Claude's Connectors**

Anthropic's Claude changelog tells IT and admins that off-by-default write tools in the Microsoft 365 connector will gradually turn on, starting December 9, unless an admin has blocked them. They will use the "Always ask" setting. This applies to eligible Team and Enterprise organizations whose connector was first added before November 9. The steps below cover a review of those tools.

1. **Open Connectors and review the write tools.** Anthropic names Connectors as the place where the Microsoft 365 write tools can be examined.

2. **Block every tool that should be off.** Make this decision for each write tool before saving, because of what saving does.

3. **Understand "Always allow" first.** When a tool carries this setting, Claude may use it without asking anyone beforehand. Anthropic says this includes "Automatically approve" mode and some scheduled tasks.

4. **Save only when the choices are final.** Saving applies at once. Any tools left unblocked turn on at that moment, rather than through the gradual rollout.

One warning concerns choices that members of the organization have already made. A member may have selected "Always allow" for a tool at an earlier time. Once an admin saves, such earlier choices can take effect, and Claude may stop asking before it uses those tools. An admin who saves with a tool unblocked should therefore not assume that Claude will ask for permission every time that tool is used.